`anthropic_beta_organization_webhooks` is a data source in the Anthropic Terraform provider, which manages an Anthropic organization and Claude Managed Agents resources as code. It returns webhook endpoints in `items`, a read-only attribute of type Attributes List. The provider is in public beta, so breaking changes may require updates to a configuration. `terraform init` installs it from the Terraform Registry for any configuration that uses its only official source address:

```hcl
source = "anthropics/anthropic"
```